**Q: I've seen that the Omni Analytics plugin for Claude can build custom apps. I assume it has tools for apps and drafts, including one for publishing a draft?**

It does. The Omni Analytics plugin lists five app and draft tools: `getApp`, `getAppDraft`, `patchApp`, `putApp` and `publishDraft`. The last of these, `publishDraft`, is the one whose name refers to publishing a draft. All five sit in a row in the plugin's list of 24 tools, between `listBranches` and `startDashboardDownload`. Building new dashboards and custom apps is among the uses stated on the plugin's Claude marketplace page, together with asking business questions, exploring existing team content and setting up schedules and routines.